**When to stop reading a subagent's preview stream**

A reader attached to a subagent's thread stream in Claude Managed Agents (beta) needs to know where to put incoming preview text and when to quit. The text goes into state that belongs to that connection alone, so every additional stream opened with `event_deltas[]` gets a separate accumulator of its own. The loop ends once the thread is awaiting input or has paused at the session's shared budget. The event that reports this, and the one to exit on, is `session.thread_status_idle`.